**Covering security, performance, and tests in one review**

One reviewer tends to settle on a single kind of issue at a time. Dividing the criteria into independent domains lets security, performance, and test coverage all get thorough attention simultaneously. In Claude Code, you can ask for three teammates on PR #142, one per domain, and have each review and report findings. All of them read the same PR through a different filter, and the lead session combines the results once they are done. This pattern is a parallel code review, a use case for Claude Code's experimental agent teams.